**The Infrahub plugin for Claude Code is just a schema helper, right?**

No, schemas are only one of ten areas its skills cover. The Infrahub plugin for Claude Code, which supports developing on top of Infrahub, also has skills for objects, checks, generators, transforms and menus. Beyond those, it includes skills for data analysis and for repo auditing. Two more skills deal with concept teaching and with ecosystem issue reporting. Taken together, its listing in the Claude plugin marketplace names schemas, objects, checks, generators, transforms, menus, data analysis, repo auditing, concept teaching and ecosystem issue reporting as the skills the plugin includes.